`terraform apply` opens two connections when it uses the Anthropic Terraform provider: one for the plan and another for the apply. On GitHub Actions that matters, since the Claude API by default accepts a GitHub Actions identity token only once. With the federation environment variables, the command fails. With a federation profile, the access token is saved, and the second connection uses it. Configure GitHub Actions jobs with a profile for this reason.